# Troubleshooting: signing in with Claude from a connector (beta)

These entries cover problems that can arise when an application lets people sign up with their Claude account while adding its connector in Claude.

**One person has two accounts.** Check how many OAuth apps you use in the Claude Console. A person's identifier, `sub`, differs from app to app, so running one app for the product and another for the connector can produce duplicate accounts. Use one app for both.

**Only test users can sign in after a settings change.** Look at whether someone added a redirect URI to a live app. The connector flow needs a redirect URI that points to your authorization server, entered on the **Settings** tab and saved with **Save changes**. On a live app, a new URI can trigger a review that can restrict sign-in to test users. No addition is needed if a registered URI already points to that server.

**Organization members lost the ability to sign in.** If **Who can link** on the **Settings** tab was **Limited to your organization** and the app was then opened to other people, members who aren't test users can be blocked until Anthropic approves it.

**A tester can't sign in.** When **Who can link** is **Test users only**, the person has to be added as a test user.

**Claude's request arrives without `idp_hint=claude`.** Claude adds that parameter when the person picks **Continue with Claude** in the connector dialog box, as a request to skip your login form and sign them in with Claude. Its absence is expected when the person picks **Use a different login**.